**Q: Our admin put our in-house plugin on the managed list, so I assume it can record analytics rows through `$.telemetry` in Claude Code. Correct?**

No. Claude Code's built-in `telemetry` mod puts a gate above its `telemetry.log` and `telemetry.mark` hooks. The gate serves plugins built into Claude Code and installed plugins that the host holds as official, such as those from an official marketplace. A row or a mark from any other plugin is refused with a reason, whether a person installed that plugin or an administrator listed it. The gate knows who is calling because the host stamps every call with the plugin that raised it, as `next.origin`, and the gate reads its `tier`, `isOfficial` and `pluginId`.